**Q: Cart and checkout aren't listed as flows in commerce-builder, so how do they get tested on a shopping agent?**

They are base tools that every shopping agent carries, and their behaviors are pinned once instead of per flow. The `/add-commerce-flow` command of the commerce-builder plugin (repository anthropics/commerce-agents) lists four eval checks for them:

- "make it three" updates the cart line (`cart_item_count`).
- A browse turn never writes (`never_calls`).
- Checkout is staged and never reported as placed.
- A turn that owes no UI component sends none (`no_ui`).

The base tools include `get_cart`, `add_to_cart`, `update_cart_item`, `remove_from_cart` and `checkout`.